One platform engineer keeps a shared calendar of dates when third-party dependencies might stop working, so that her vulnerability-tracking service is never caught out. She needs an entry for Claude Mythos 5.2, the model that her verified organization calls as `claude-mythos-5-2`, and has pencilled in a guess of six months.

Anthropic has published a firmer figure. Claude Mythos 5.2 was released on November 9, 2026, and its retirement is set at not sooner than November 9, 2027, one year after release. That second date is the earliest possible retirement, not an announced shutdown day, so the calendar entry should read "earliest retirement" and not "end of service". The model's status is "Active (verification required)". Anthropic's model deprecations page lists the lifecycle status and retirement commitments for every Claude model, and it is the place to check as November 2027 approaches.